Students and teaching contexts differ, so an instructor who introduces the AI Fluency Framework has a choice to make about how to teach it. The options are a linear approach, a non-linear approach, a focused approach, or a loop-based approach. Choosing among them and adapting the choice is one of the learning outcomes of the Claude Academy course Teaching AI Fluency.